Devraj, a freelance developer, builds on Claude through a Claude Platform (Claude Console) organization. A client asks him for a tool that looks up a plugin's newest release, and he plans to prototype it in his own account. That plan will not work. The Claude Plugins API, including the Get Plugin Version endpoint (`GET /v1/organizations/plugins/{plugin_id}/versions/{version}`), is available to Claude Enterprise organizations only.

Two kinds of organization are explicitly excluded: Claude Platform (Claude Console) organizations such as Devraj's, and organizations with HIPAA readiness enabled. His first step is to confirm that the client's organization is on Claude Enterprise and does not have HIPAA readiness enabled. If both hold, the tool can run against that organization with an accepted credential, such as an Admin API key with the `read:plugins` scope.